Midway through a practice set, a foreign-trained lawyer preparing for a U.S. bar notices a bracketed tag beside a rule and wonders whether she can trust the question. She is using the bar-prep-questions skill from the law-student plugin in Anthropic's claude-for-legal repository. The skill tells Claude never to present a rule it is unsure of without marking it `[UNCERTAIN]` or `[VERIFY]`, for example `[VERIFY: rule — confirm against your prep course outline]`. Her next step is to check the cited rule against her prep course before relying on that question. The skill explains the policy in its own voice: "A wrong rule I state confidently is a worse study session than one I skip."